Marisol had inherited a ten-year-old PHP web shop from a contractor who left no documentation. She already used Claude Code for her JavaScript projects and wondered whether it could get proper language-aware help for PHP too.

The PHP LSP plugin in the Claude marketplace is meant for this. LSP refers to a language server, a program that analyzes code in one language and supplies code intelligence to other tools. PHP LSP integrates Intelephense into Claude Code, and its listing describes Intelephense as a high-performance PHP language server. The listing summarizes the plugin as "PHP language server (Intelephense) for code intelligence."

To use it on the shop, Marisol installs the PHP LSP plugin and also installs Intelephense globally, which the plugin requires:

```
npm install -g intelephense
```